Two field values and one possible blocker decide the last step of sharing Claude Opus 5.6 prompts and responses with Anthropic on Claude Models on Google Cloud (Google managed). The blocker is VPC Service Controls, which stops data sharing by default until a Google Cloud support case allows it for a protected project. The values are `ANTHROPIC` for `publisherModelConfig.dataSharingEnabledProvider` and `dataSharingEnabledProvider` for `updateMask`. Both go, for the model `claude-opus-5-6` and once per location (`us` or `global`, for instance), into a `setPublisherModelConfig` request.